To mark the change figure on a KPI (headline number) card as good or bad, a dashboard can color it by status. Green #28a745 is used for a positive change and red #dc3545 for a negative one, while gray #6c757d is the neutral status value. These are the variables `--positive`, `--negative` and `--neutral` in the CSS of `/build-dashboard`, a skill of Anthropic's Data Analyst plugin. The selectors `.kpi-change.positive` and `.kpi-change.negative` apply the first two.

```css
.kpi-change.positive { color: var(--positive); }
.kpi-change.negative { color: var(--negative); }
```